Suppose pods running as the Kubernetes service account `inference-worker` in namespace `inference` should reach the Claude API as an Anthropic service account. Claude Workload Identity Federation (WIF) recognizes them by the token's `sub` claim and projected audience, configured as follows:

```json
{
  "name": "onprem-inference",
  "issuer_id": "fdis_...",
  "match": {
    "subject_prefix": "system:serviceaccount:inference:inference-worker",
    "audience": "https://api.anthropic.com"
  },
  "target": { "type": "service_account", "service_account_id": "svac_..." },
  "workspace_id": "wrkspc_...",
  "oauth_scope": "workspace:developer",
  "token_lifetime_seconds": 3600
}
```

This object is the federation rule. The pod refers to it through `ANTHROPIC_FEDERATION_RULE_ID`, set to the rule's ID of the form `fdrl_...`.